**Q: I had a bookmark to the MCP Tasks extension spec on GitHub and it's dead now. I also use Skills. Did these extensions change, or get dropped?**

Neither. SEP-3392 (Extension Lifecycle, created 2026-09-25) classifies three Model Context Protocol extension repositories as Beta: `ext-skills`, `ext-tasks` and `ext-server-card`. Their specifications move to `specification/beta/`, and that move breaks links pointing at the old paths on the default branch. Links to a tag or commit keep working, and the extensions page on the MCP website is the stable entry point. The reclassification itself leaves their identifiers and wire behavior the same, so your code needs no change because of it. Keep in mind that Beta extensions may still make breaking changes with Extension Maintainer approval only.